While wiring up an eval for a Claude app that turns sales figures into web pages, a developer records each generated file by its absolute path in her home folder. She isn't sure whether this suits the report, or whether the answer depends on which report builder ends up running.

The claude-api skill's build-eval workflow uses one rule for both builders. Every attachment `ref`, the field that points to an artifact file, is a path relative to the flow root, which is the `.claude/hillclimb/<flow>/` directory in the project. A page saved in `baseline/out/` under that directory is referenced like this:

```json
{"kind":"html","ref":"baseline/out/case_3.html"}
```

The full viewer, `build-report.mjs`, renders the referenced file. With `build-report-lite.mjs`, nothing is rendered and she opens the referenced path by hand. She changes her runner to write flow-relative paths, and the same results serve either builder.